An automation meant to fire at 2am, or whenever an alert arrives, is of limited use if it needs the developer's laptop to stay open. Running the work on Claude Code's web infrastructure removes that dependency on the user's laptop. This is how routines in Claude Code operate, according to Anthropic's research preview announcement of April 14, 2026.